**Q: I heard the IDC research on Claude Code's business value was sponsored by Anthropic. Is that right?**

Yes. Anthropic describes the IDC study as sponsored by Anthropic, and it shared the findings in an article dated December 3, 2026, titled "Understanding the business value of Claude Code". The study looked at four enterprises. It covered two things about them: how they use Claude Code across the software development life cycle, and the value they have realized from it. Anyone citing the findings should keep both details attached, namely that Anthropic was the sponsor and that the study concerned four enterprises.